Reaching Claude Fable 5.2 through Amazon Bedrock, Google Cloud Agent Platform, or Microsoft Foundry does not take it outside the policies that govern it in the Claude apps and on Claude Platform. Those policies attach to the designated model itself, wherever it is offered, third-party clouds included. Claude Fable 5.2 is treated this way because Anthropic has designated it a Covered Model, and the same reach applies to every Covered Model from its designation onward.